**Is there a way to stop Claude Code from editing files outside my project?**

Yes, for its file tools. Claude Code has a setting named `permissions.blockWritesOutsideWorkingDirectories`. Once it is set, the Write, Edit, and NotebookEdit tools refuse any path that lies outside your working directories, so those three tools stay inside the project.

The limit is on those three tools only. Shell commands, MCP tools, and hooks are not covered by the setting, which means it does not restrict where they write. Treat it as a boundary on Write, Edit, and NotebookEdit, and not as a block on every way that a file could be changed during a Claude Code session.